An attorney has inherited a supplier relationship from a colleague who left. Much of the history sits in inboxes, shared folders and team chat. The vendor-check skill in Anthropic's Legal Productivity Plugin (anthropics/knowledge-work-plugins) searches these places when they are connected. In email it looks for contract-related messages from the last 6 months, NDA or agreement attachments, and negotiation threads. In document storage such as Box, Egnyte or SharePoint, it looks for executed agreements, redlines and drafts, and due diligence materials. In chat such as Slack or Teams, it looks for contract requests involving the vendor, legal questions about the vendor, and relevant team discussions from the last 3 months. The two time windows differ, so a chat discussion from five months ago falls outside the window while an email of that age falls inside it.